A game studio's tools programmer, Owen, starts Claude Code and gets `No workspace ID found`. The message mentions a `workspaceId` constructor option, so he spends ten minutes searching his settings for somewhere to pass it.

That option is not meant for him. It serves developers who call Anthropic's SDK from their own code, and Claude Code users should ignore it. Owen's studio uses Claude Models on Google Cloud (Anthropic managed), the Anthropic-run Claude API reached through a Google Cloud project, and Claude Code takes the workspace ID from an environment variable. The ID starts with `wrkspc_`. He adds it to the `env` block of `~/.claude/settings.json`, beside the other provider variables:

```json
{
  "env": {
    "ANTHROPIC_GOOGLE_CLOUD_WORKSPACE_ID": "wrkspc_01ABCDEFGHIJKLMN"
  }
}
```

The value above is a placeholder for his own workspace ID. Once it is saved, he restarts Claude Code.